Because Sentry will not send a skipped issue again, an issue dropped with the log line "fixes are already running" has to be started by hand using `npm run fix -- <SHORT-ID>` when capacity frees up, or the concurrency limit must be raised. A run marked `failed` with `stopped: budget_reached` has spent its allowance; it resumes if the paused session's budget is increased in the Console, while a higher configured value applies to new sessions. In the Sentry autofix quickstart for Claude Managed Agents, these two limits are `AUTOFIX_MAX_ACTIVE` and `AUTOFIX_MAX_USD` respectively.